**Showing the update style instead of listing prohibitions**

A developer who wants an agent to report more often, or in a different voice, might begin with a list of things to avoid. Such instructions tend to work less well on Claude Opus 5 than samples of the desired style. A better prompt describes the intended updates and includes examples of good ones. Explicit description is the same lever that reduces Claude Opus 5 narration, applied here to expand or reshape it.